**Q: `claude purge` failed with "Couldn't delete". Just run it again?**

Run it again, but only as the second step. When Claude Code's `claude purge` command, which removes the locally stored state for a project, reports `Couldn't delete`, start with the items it names. For each one, either fix whatever caused the failure or do what the printed instructions say. After that, repeat the same command, for example:

```bash
claude purge ~/work/my-repo
```

Here `~/work/my-repo` stands for your project's path. Add the path on the rerun if your first attempt omitted it and you selected the project from the interactive list. One exception applies to older releases: if the failed attempt ran on a version before v2.1.339, also delete manually any listed paths inside `~/.claude/projects/`, `~/.claude/tasks/`, `~/.claude/debug/` or `~/.claude/file-history/`.